**Tool output in Compliance API local session transcripts stops at 10 KB. Can I pass 0 for unlimited?**

Passing `0` returns 400 Bad Request, and no unlimited setting exists. Use `-1` for the server maximum, about 1 MiB per string. On the local session messages endpoint (Claude Enterprise), `tool_use_input_max_bytes` caps tool call inputs and `tool_result_max_bytes` caps tool results. Each defaults to 10,000 bytes, and values above the maximum are clamped to it.

```bash
curl --fail-with-body -sS \
  "https://api.anthropic.com/v1/compliance/apps/sessions/local/clls_01HxKpLmNoPqRsTuVwXyZaBc/messages?tool_use_input_max_bytes=-1&tool_result_max_bytes=-1" \
  -H "x-api-key: $ANTHROPIC_COMPLIANCE_ACCESS_KEY" \
  -H "anthropic-version: 2026-10-21"
```

Blocks of type `text` are always limited to about 1 MiB, which no parameter raises. One at that bound carries `"truncated": true`.